Does guidance given to a notes cleanup affect only the final layout, or also what Claude pays attention to? A developer of a choir-rehearsal planner needs to know before writing any.

In Claude Managed Agents Dreams, a research-preview feature that turns a memory store and past sessions into a reorganized output store, the optional `instructions` field reaches the whole pipeline. It steers what is synthesized, covering which material gets a close reading, what is merged or dropped, and how the output memory store is structured. One string in the Python SDK can touch all three:

```python
dream = client.beta.dreams.create(
    inputs=[
        {"type": "memory_store", "memory_store_id": store_id},
        {"type": "sessions", "session_ids": [session_a, session_b]},
    ],
    model="claude-opus-5-6",
    instructions="Focus on repertoire decisions; drop one-off room changes; group notes by concert.",
)
```

Line-level edit commands in this field generally produce no change.